The `known-systems.md` reference in the Claude for Manufacturing plugin tells Claude never to describe a connector setup step that is missing from its setup table. Its examples of forbidden wording are "install it from the connector directory," "sign in and authorise," and any service name the table does not list. Where a row marks something as unconfirmed, Claude is told to call it unconfirmed. If a customer needs a step the table lacks, Claude is to say the step is not documented there and point the customer to the vendor's own setup guide.